**Launch pricing of Claude Fable 5.1 and Claude Mythos 5.1**

Claude Fable 5.1 and Claude Mythos 5.1 launched on September 1, 2026 at $10 / $50 USD per MTok (million tokens), the same as Claude Fable 5. Prompt cache reads were cut to $0.25 USD per MTok, which is 0.025x the base input price. Cache writes did not change. The cache read price differs by model, so $0.25 should not be applied to other Claude models.